`$.session.waitUntil` is a call that Claude Code 2.1.333 added for mods, the plugin code that extends Anthropic's terminal coding tool through hooks and `$` calls. A mod uses it to register work that should get time to finish at exit. Runs started with `claude -p` and SDK runs then wait for that registered work when they exit, for up to 30 seconds.